A city attorney has interviews booked for tomorrow with unionized parks employees. While he opens the matter in the employment-legal plugin from Anthropic's claude-for-legal repository, two warnings come up, and he asks whether the interviews can go ahead.

The plugin's internal-investigation skill says: "Do not interview until the protocol is adjusted." One warning is the Weingarten flag, raised by union representation or a collective bargaining agreement. The other is the Garrity flag, raised when the employer is public or acts under color of state law. Either one alone triggers the same steps.

Claude is told to research the applicable rules before interviews are conducted, cite primary sources and verify currency. For Weingarten, the rules are the NLRA and state public-sector labor statutes. For Garrity, they are the 5th Amendment and the Garrity line of cases, plus any state analogs. His matter needs both lines of research.